# Decision guide: when a tres-tx-story lookup goes wrong

`tres-tx-story` is the skill in the TRES Finance plugin for Claude Code that fetches a blockchain transaction from TRES by its hash, diagrams it and explains it. It prescribes a response for each of four problems.

**Did authentication fail?** Claude tells the user to check the TRES connection and re-authenticate.

**Was the transaction not found?** Claude reports that the hash wasn't found in TRES, then asks whether the user wants to check the hash or try a different one.

**Did the transaction come back without children?** Children are the sub-transactions, each recording one token movement. With none present, the output is reduced to the header, a single line holding the shortened hash in a monospace pill plus the chain, date, function name and success mark:

```
[hash-pill: 0xABCD...1234]   Chain · Date · function() · ✓ success
```

Claude adds the note "No asset movements recorded — the tx may be a failed or contract-only interaction."

**Are fiat values missing?** A fiat value is the USD equivalent of a movement. Claude shows the amounts without USD and includes the note "USD value unavailable for some assets."

**Did none of these apply?** The full widget is rendered. Under the header and diagram, three stat cards sit in a three-column grid: total sent (red), total received (green) and gas paid (orange). Each value is kept below 12 characters, in formats such as `−$272,910`, `264K LP` or `0.127 ETH`, and a sublabel gives the token breakdown if more than one asset is involved.